When a session in the Claude Managed Agents beta needs MCP authentication or environment variables held as vault credentials, the vault is attached as the session is created. The request refers to each vault by its ID, for instance `vlt_abc123`. A session with no such need can leave the field out, since it is optional. In the CreateSession body, that field is the array `vault_ids`.

```json
{ "vault_ids": ["vlt_abc123"] }
```